**Comparing `except` and `only` in `anthropic_beta_agents`**

In the public beta Anthropic Terraform provider (`anthropics/anthropic`), the `anthropic_beta_agents` data source reports which tools' results supply URLs that an agent's `web_fetch` tool may fetch. The information sits under `items.tools.agent_toolset_20260401.configs.web_fetch.url_sources`. Two attributes there, `client_tool_results` and `server_tool_results`, share the same four read-only attributes: `all`, `except`, `none` and `only`.

This comparison concerns `client_tool_results`, which deals with custom tools. Within it, `all` and `none` have no nested fields, while `except` and `only` each hold a list named `tools`.

| | `except.tools` | `only.tools` |
|---|---|---|
| What the list names | Tools whose results do not contribute URLs | Tools whose results contribute URLs |
| Number of entries | Between 1 and 128 | Between 1 and 128 |
| Names in the list | Each one different | Each one different |
| Empty list | Rejected | Rejected |
| Used in place of an empty list | "all", to leave out no tool's results | "none", to allow no tool's results |

The two lists point in opposite directions, and so do their substitutes. Excluding nothing is expressed with "all" because `except.tools` cannot be empty. Allowing nothing is expressed with "none" because `only.tools` cannot be empty.

Entries have the same shape in both lists. Every entry carries a read-only string, `name`, which is the name of the tool. That name is compared exactly, so upper and lower case letters count as different.